Only four people at a 600-person theater ticketing company work on its seat-recommendation bot, and they sit in two organizational units, Engineering and Data. The administrator allowing the Claude Console app in the Google Admin console wonders whether he has to switch it on for the whole staff.

He doesn't. When the app for Claude Models on Google Cloud (Anthropic managed) is being allowed, the **Scope** step determines who is covered, and it offers two routes. To cover the people who hold `roles/claude.admin`, the only predefined IAM role that opens the Claude Console, he clicks **Select org units**, then **Include organizations**, ticks the checkbox for each organizational unit they're in, and clicks **Select**. To cover everyone, he leaves the top organizational unit selected. Either way, **Continue** comes next.

He picks Engineering and Data, since all four admins are in those units.